The trigger for upsizing a self-hosted Claude Managed Agents server for dynamic workflows (beta) is how often workflow runs approach 128 agents working at once. A workflow run is the background execution of an agent-written script, and 128 is the most workflow agents that one server runs concurrently with the default `scheduler.max_concurrent_turns`. When runs are often near that number, give each server 4 vCPUs and 8 GiB of memory, and add 1 GiB if you use the Files API.